**Two events that add threads, and the stream at session level**

Delegation and workflow runs both create session threads at runtime in Claude Managed Agents (beta). Delegation is the session's agent handing a task to a subagent, and a workflow run is the background execution of a program that runs many agents. Alongside those added threads stands the session-level event stream, where the agent that the session runs reports what it is doing. That stream is the primary thread.